**Which fields Update External Key can change**

Update External Key, the Claude API endpoint at `POST /v1/organizations/external_keys/{external_key_id}`, treats its three body fields differently. `display_name` can always be edited. `geo` (the data residency geo) and `provider_config` (the KMS provider identity and auth coordinates) can no longer be changed once any workspace references the external key config. A stricter rule applies to Google Cloud keys, whose provider and `key_name` are never changeable.